**When a media limit on user turns cannot be avoided**

Some clients must limit how many images or documents their user turns carry. Under preserved thinking on the Claude API, removing earlier media changes the history that `thinking` blocks were signed against (pattern `media_stripped`), so the application has to accept one edit every time the limit is crossed. The removal should be deterministic, and it should go below the limit, leaving headroom instead of stopping exactly at it. The target level for the strip is therefore cap-minus-headroom.